**I want to write my own tool for the claude-quickstarts computer-use-best-practices agent. Where are the shared abstractions that the existing tools build on?**

Start with two files in `computer_use/tools/`. `base.py` defines `Tool`, an abstract base class, along with `ToolCollection`. `result.py` defines `ToolResult` and the helpers for image and document content blocks.

The same directory fully specifies every computer-use and browser-use tool the model sees, so you can read the exact name, description and JSON schema sent in the API call. Files such as `computer.py`, `browser.py` and `shell.py` are working examples to read alongside `base.py` and `result.py`. The experimental advisor tool is the one exception: it is not defined in `computer_use/tools/`, because it runs entirely on Anthropic's side and has no client-side `execute()`.